**Knowing when all agent versions have been listed on Amazon Bedrock**

Code that pages through a Managed Agents (beta) agent's versions with the Claude API on Amazon Bedrock has to handle two signs of the end: a null cursor and a cursor field that is missing altogether. Both mean that no results remain. Otherwise the response carries an opaque string that starts with `page_` and fits `^page_[A-Za-z0-9_-]+$`, pointing at the following page. In the List Agent Versions response, the field to check is `next_page`.